A `404` from `GET /v1/organizations/claude_code/managed_settings/rbac_groups/{rbac_group_id}` in the Claude API can be caused by beta access. An organization that has not been enabled for the Claude Code Managed Settings API beta, which is restricted to Claude Enterprise organizations, gets that status, and so does any request sent without the beta header. Each call to this endpoint, Get RBAC Group Claude Code Managed Settings, must therefore carry:

```
anthropic-beta: ce-claude-code-managed-settings-2026-10-06
```